The "Features of Claude" module in the Claude Academy course "Claude with Google Cloud's Vertex AI" covers extended thinking, image support, citations and prompt caching. Prompt caching receives three lessons, titled "Prompt caching," "Rules of prompt caching" and "Prompt caching in action." A quiz on features of Claude closes the module, and the Model Context Protocol module comes next.